**Java classes, Go struct tags, Ruby `BaseTool`, `betaTool()` and `BetaRunnableTool` under eager streaming**

These five ways of defining tools for the Claude SDK Tool Runner (beta) do not fully validate tool input. Java's annotated classes, Go's struct tags and Ruby's `BaseTool` let a missing required field through. TypeScript's `betaTool()` and PHP's `BetaRunnableTool` hand `run` whatever was parsed. Since `eager_input_streaming` also switches off the Claude API's buffering and validation for a tool, choose one of two safeguards: validate inside `run`, or leave the flag off for that tool.